# When backoff and a one-block cleanup both come up empty

A developer waits, resends the unchanged request to `claude-sonnet-5-5`, and gets the same 400. Next they strip out the single thinking block that the message points at, which isn't enough either. The resend fails because the altered content remains in the conversation history, and preserved thinking checks each thinking block against the content ahead of it. Neither reaction resolves the Claude API error that says a thinking block "is bound to a different conversation"; its long-term fix is code that only appends to the history.